**Remove worktree in `/exit`, Claude Code 2.1.286**

Remove worktree, an option offered by Claude Code's `/exit` command, had its timing changed in version 2.1.286 on September 30, 2026. It was moved to run after Claude Code stops the servers and shells that it started in that worktree. On Windows, those servers and shells could keep the worktree's folder from being deleted.